Working in his project folder, a game developer named Ravi asks Claude Code to look at a config file in another repository elsewhere on his disk. Claude pauses and requests permission first, and Ravi wonders whether something is broken.

Nothing is wrong. Claude Code's `Read` tool reads the contents of files, and in Manual mode it asks before reading most files outside your working directories. The other repository is not one of Ravi's working directories, so the prompt is expected while his session is in Manual mode. The rule covers most such files rather than every one. Ravi can approve the request to let Claude read the config. To shape when Claude asks, he configures permission rules in his settings, which refer to the tool by its exact name, `Read`.